**Q: What's the minimum I have to build so the model can load an Agent Skill? My agent can already read files from disk.**

Then you need no special infrastructure for loading, since the agent's existing file-reading capability is sufficient. The pattern is called file-read activation. The model takes the `SKILL.md` path from the skill catalog, for example `/home/user/.agents/skills/pdf-processing/SKILL.md`, and calls its standard file-read tool with that path. The file content comes back as a tool result.

This is the simplest approach when the model has file access. Make sure each catalog entry includes the `location` field, because that is where the path comes from. A model that can't read files directly needs a dedicated activation tool instead.